GitHub Actions and GitLab.com are shared issuers on which the Claude API rejects a Workload Identity Federation rule that fails to name your own organization, project or repository. Such a rule would accept tokens from every customer of the issuer. Don't count on that check for other issuers; name your own organization, project or repository in each rule yourself. For GitHub Actions, identify the repository with the `repository_id` claim:

```hcl
claims = {
  repository_id = var.github_repository_id
}
```